Admin API keys in Claude for Government, which give scripts read-only access to audit events or usage reports, never expire. They also aren't tied to the person who created them. A change in staff therefore doesn't stop a key by itself. When someone who has a key changes role or leaves, the way to stop that key is to revoke it.